**The feed says `otlp_headers_change` is `"set"`. Can I see the new header values, and does that prove they're different from before?**

No on both counts. `otlp_headers_change` belongs to the `org_cowork_otlp_settings_updated` activity in the Claude Compliance API feed (`GET /v1/compliance/activities`), and it reports whether the headers for the organization's Cowork OpenTelemetry export were set or cleared. Header values are never included in the record.

`"set"` is written for any non-empty submission, and that includes resubmitting a value that has not changed. It shows that headers were submitted, without showing that they differ. The field is optional, and its possible values are `"cleared"`, `"set"`, `"unspecified"` and null.